**Our LBO workbook has some VBA macros doing part of the calculation. Can audit-xls vouch for those numbers too, or what does it do with them?**

It flags the limit in the audit. When a model uses VBA macros, the audit-xls skill in Anthropic's anthropics/financial-services repository tells Claude to note any macro-driven calculations that can't be audited from formulas alone. The skill's checks look at things like formula errors, inconsistent formulas and broken cross-sheet links, and a result computed by macro code may not be auditable from the cell formulas. For your workbook, expect Claude to point out those macro-driven calculations so that you know which figures the formula review couldn't verify.